**Type and default of `prependPlugins` and `appendPlugins`**

`prependPlugins` and `appendPlugins` are the two Claude Code settings that order managed plugins' mods before or after the mods a user installs. Each takes an array of `plugin-name@marketplace-name` strings, such as `acme-audit@acme-tools`, and both are unset by default. Listing an id doesn't guarantee it is applied: in managed settings, Claude Code skips any id whose plugin doesn't count as your organization's.